With `OTEL_LOG_RAW_API_BODIES` set, Claude Code logs request bodies for API request attempts and response bodies for successful responses. To match a logged response to the precise request behind it, join the two OpenTelemetry events on a shared UUID. The `claude_code.api_request_body` event carries it for its attempt, and the `api_response_body` event of the successful attempt repeats it. That UUID is `request_body_id`, available from Claude Code v2.1.274 onward.